**Timeline: the removal of Claude Sonnet 4.6 from Claude's model selector**

**November 24, 2026: the announcement.** Anthropic posted a changelog entry on claude.com, marked "Deprecated," giving two weeks' notice that Claude Sonnet 4.6 would leave the model selector, where users choose the Claude model they work with. The notice concerned Free, Pro, Max, and Ultra plans, in chat and in Claude Cowork, with Claude Desktop and Claude Mobile included. It did not cover the Claude API, Claude Code, or Team and Enterprise plans.

**Before December 8, 2026: manual switching.** Anthropic cautioned that not everything would change models automatically. In its words, "Some chats, tasks, and scheduled tasks won't switch on their own, so pick Sonnet 5.5 in each one before December 8." The model meant here is Claude Sonnet 5.5.

**December 8, 2026: the removal date.** On this day Sonnet 4.6 was due to leave the selector for the affected plans. Anthropic said that nothing would be deleted.

**From December 8, 2026 onward: chats begin to move.** According to the entry, Sonnet 4.6 chats would start moving from that day as their owners continued them. A chat that moved would go to Claude Sonnet 5.5 or to the user's default model.

The announcement therefore described two paths. On one, a chat changes model when it is continued on or after December 8. On the other, a chat, task, or scheduled task does not switch by itself, and the user was told to select Sonnet 5.5 in it ahead of the date.